**Porting a blank-row check from Python to Go**

One comparison covers both fields in Python, where a Usage and Cost Analytics API row without a project or without tags holds `None`. Ruby is just as uniform with `nil`, and so is Java with `Optional.empty()`. Moving that check to the Go SDK calls for two separate tests. Absent tags appear as `nil` in `Tags`, whereas an absent project appears as `""` in `ClaudeProjectID`. This applies to reports by project and project tag, which are in beta.